# Design note: where application code fits in the Claude Agent SDK loop

**Context.** We are embedding an agent in our application with the Claude Agent SDK, the standalone TypeScript and Python package that exposes Claude Code's autonomous agent loop. It gives us programmatic control over tools, permissions, cost limits, and output. This note records how we check a tool call before it executes.

**How the loop behaves.** Starting an agent runs the execution loop that also powers Claude Code: evaluate the prompt, call tools, receive results, repeat until the task is complete. One pass through that loop is a turn. When Claude's output in a turn includes tool calls, the SDK executes them and hands the results back to Claude automatically. Control does not return to our code between the request and the next evaluation.

**What we can observe.** The SDK yields messages while it works. A tool request arrives as an `AssistantMessage`. After the SDK has run the tool, it yields a `UserMessage` with the output, and the same results go to Claude for its next decision. A `UserMessage` with tool output therefore describes a call that has already happened, which makes it useful for logging and too late for stopping that call.

**Decision.** Checks on tool calls go into hooks. Hooks are the Agent SDK mechanism that lets us intercept, modify, or block a tool call before it runs. If an agent that is fixing tests requests an `Edit` or `Bash` call that we do not want, a hook can change the call or block it ahead of execution. The code that reads the message stream stays responsible for progress display and for the final result.